# Alert events and change events compared

The endpoint reference of the pagerduty-api skill, in the pagerduty plugin of Anthropic's claude-tag-plugins repository, lists two endpoints for the PagerDuty Events API v2. Both sit under the base URL `https://events.pagerduty.com`. Neither uses an `Authorization` header, because a `routing_key` inside the body authenticates the call.

| | Alert events | Change events |
|---|---|---|
| Endpoint | `POST /v2/enqueue` | `POST /v2/change/enqueue` |
| Purpose | Trigger, acknowledge or resolve an alert | Submit a change such as a deploy or config change |
| `payload` fields | `summary`, `source`, `severity`, `timestamp`, `component`, `group`, `class`, `custom_details` | `summary`, `source`, `timestamp`, `custom_details` |

An alert event describes its subject in more detail. Its `summary` is brief text shown in the PagerDuty UI, its `source` is a hostname or system identifier, and `custom_details` holds arbitrary JSON. The alert payload also has `severity`, `component`, `group` and `class`, four fields that the listed change payload does not include. For the alert endpoint, the reference gives the response as status `202` with this body:

```json
{"status":"success","message":"Event processed","dedup_key":"..."}
```

A change event has a smaller shape. The reference writes its body in shorthand, showing field names without values:

```
{"routing_key","payload":{"summary","source","timestamp","custom_details"},"links":[{"href","text"}]}
```

The top level of that body holds the routing key, the payload and a list of links, and each link has an `href` and a `text`. A deploy or a config change therefore goes to `/v2/change/enqueue`, while an alert goes to `/v2/enqueue`.